Suppose a new user of Claude through AWS waits several minutes on an unchanging page, briefly sees "Not found" while being redirected at sign-in, and then finds no usage recorded right after a first request. None of these signals a failure on Claude Platform on AWS. Provisioning takes a few minutes under a **Sign-up in progress** banner that never shows a progress bar. The redirect message is safe to dismiss, and usage figures may need a few minutes to reach the Claude Console.